**Briefing: the Etherscan connector for Claude**

Etherscan is listed in the Claude marketplace as a connector, an add-on that gives Claude tools for reaching an outside service. Its stated purpose is to explore wallets, tokens, transactions, contracts, logs, blocks and gas across 60+ EVM chains. EVM stands for Ethereum Virtual Machine, and an EVM chain is a blockchain compatible with it. The listing describes Etherscan itself as "the most-used block explorer in crypto." A block explorer is a service for looking up what has been recorded on a blockchain.

*Data path.* Claude reaches onchain data through the Etherscan API V2. A single endpoint covers all of the 60+ chains. The listing names six of them: Ethereum, BNB Chain, Polygon, Arbitrum, Optimism and Base.

*Setup requirements.* According to the listing, the connector needs neither an API key nor an account.

*Limits on access.* The access is read-only. The listing says this holds for every tool in the connector: each one retrieves public blockchain data and "never signs transactions, moves funds, or modifies state." Claude can therefore report what a wallet holds or how a transaction ended, but the connector gives it no means of sending coins or changing a contract's state.